**Renewal is still your task**

Renewing the server certificate ahead of its expiry, and protecting the private keys, remain your responsibilities even when certificate setup is automated. The automation generates a CA and a server certificate inside your own environment, where the private key stays, and sends Anthropic the public certificate of the CA alone. That automated mode is programmatic access for MCP tunnels, the research preview feature on Claude Platform.